In a tabletop-game scorekeeper, Claude asks the Go backend to add two point totals. The developer expected to find two ready integers on the request and found undecoded bytes.

That is how the Anthropic Go SDK delivers tool input: `block.Input` is a `json.RawMessage`, not the parsed value. In a manual tool loop, the application decodes it. It gets the `anthropic.ToolUseBlock` variant, which represents one tool call, reads the raw JSON string with `variant.JSON.Input.Raw()`, and unmarshals that into a struct with `json` tags:

```go
switch variant := block.AsAny().(type) {
case anthropic.ToolUseBlock:
    var in struct {
        A int `json:"a"`
        B int `json:"b"`
    }
    if err := json.Unmarshal([]byte(variant.JSON.Input.Raw()), &in); err != nil {
        log.Fatal(err)
    }
    result := fmt.Sprintf("%d", in.A+in.B)
    fmt.Println(result)
}
```

The tags `a` and `b` match the property names in the tool's input schema. The `[]byte` conversion is there because `Raw()` returns a string.